**Choosing how plugins reach a custom Claude marketplace**

Several developers working on the same plugins, or a wish for version-controlled updates, points a Claude Team or Enterprise organization toward repository syncing, where a private GitHub or GitLab repository is connected and Claude syncs from it. A one-off tool, fast iteration, or plugins that live outside Git points toward manual upload of ZIP files in the admin UI. An organization with both needs can use both, for example a GitHub-synced marketplace for core plugins plus a separate manual marketplace for ad-hoc tools.